**Reusing a Claude Desktop Entra app for the Claude Office add-in**

An organization that has already registered an Entra app for Claude Desktop's Foundry sign-in can use it, with no changes, for keyless Foundry in the Claude Office add-in, because both products request one and the same scope. The add-in's choice of scope follows from how it signs people in: Nested App Authentication, a delegated flow run per user, goes together with the Azure Cognitive Services `user_impersonation` permission, and that permission's audience is `https://cognitiveservices.azure.com`. The shared scope is `https://cognitiveservices.azure.com/.default`.